The HIPAA Implementation Guide, found at `trust.anthropic.com/resources`, sets out the requirements for HIPAA readiness, the covered features, and what to confirm with your Anthropic account representative. It's worth reading ahead of time on Claude Models on Google Cloud (Anthropic managed), where HIPAA readiness applies to the entire organization and no administrator can disable it once it's enabled. Check the feature eligibility table and what HIPAA readiness does not cover before enabling as well.